**Writing a change request for Inference hooks. Which steps go in it?**

List five pieces of configuration work for your Claude Enterprise organization:

1. Allow Inference hooks for the organization.
2. Set up and test the AI security server, the HTTPS service that Anthropic calls for an allow or deny verdict before inference runs.
3. Choose what to check. **Check prompts and tool calls** is on by default, `tool_call` events also need **Validate tool calls** on, and `file` events need **Check files** (file checks are in beta).
4. Choose how failures are handled.
5. Enforce verdicts.

Name the right person as the implementer, too. Configuring Inference hooks requires the `organization:manage` permission in claude.ai, and only the Owner and Primary owner roles hold it.